The Zoom Video SDK for Windows, as the Zoom plugin's `video-sdk/windows` skill presents it, is a way to build custom video applications on the Windows platform. The skill names two integration paths: C++, or C#/.NET. The Zoom plugin is a partner-built Claude plugin in Anthropic's `knowledge-work-plugins` GitHub repository for planning, building and debugging Zoom integrations.